**Spend controls for Claude Code**

Spend controls in Claude Code consist of spend limits and rate limits, and their location depends on the API provider. Teams and Enterprise administrators set them in Organization settings at claude.ai/admin-settings/usage. Claude Console handles them through organization limits and workspace limits. On third-party clouds there are two options: the cloud's own budget controls, or a Claude apps gateway with per-user spend limits.